Before building on Web, Android, iOS, macOS, Unreal, Electron, Linux or Windows with the Zoom Meeting SDK, a developer needs the matching platform-specific development environment. A Zoom app carrying Meeting SDK credentials is also required, along with the SDK Key and Secret obtained from Marketplace. These requirements form the prerequisites list in the `build-zoom-meeting-sdk-app` skill of the partner-built Zoom plugin in Anthropic's knowledge-work-plugins repository.